**Using your own connected accounts with Claude in Slack**

To have Claude work with services that you connected on claude.ai, message it in a one-to-one Slack DM, where those connections apply. In a channel, Claude draws on them only for your own tasks and only after you give permission. What an admin has applied to the channel is a distinct set of access. Claude Tag keeps the two apart as personal connectors on one side and Claude Tag connectors on the other.